**Wrong signal or wrong key: choosing the fix in Claude Code**

Suppose Shift+Enter sends your prompt when you wanted a line break, or Option shortcuts on a Mac have no effect in the Claude Code CLI. Those symptoms concern what the terminal passes along to Claude Code, and the remedy is terminal configuration. Wanting Claude Code to respond to different keys is a separate need, handled by keybindings. If nothing is misbehaving, no terminal configuration is required, since the CLI runs in any terminal as it is.